Months after an experiment, a principal investigator looks at a converted result and wants to trace it back to the raw export and to the software that converted it.

For output in the Allotrope Simple Model (ASM), a JSON-based standard for instrument data, the data system document records this. The ASM schema overview in the instrument-data-to-allotrope skill, part of Anthropic's bio-research plugin, says every ASM output must include it, with seven fields:

- `ASM file identifier`: the output filename
- `data system instance identifier`: the system ID or "N/A"
- `file name`: the source input filename
- `UNC path`: the path to the source file
- `ASM converter name`: the parser identifier, such as "allotropy_beckman_coulter_biomek"
- `ASM converter version`: the version string
- `software name`: the instrument software that generated the source file

The investigator reads `file name` and `UNC path` to find the raw export.